Hana maintains a busy issue tracker. She worries that an automated bug fixer, misled by crafted error text, could word its proposal so that merging it closes unrelated tickets.

The Sentry autofix quickstart in anthropics/claude-quickstarts leaves pull request creation to the host server. `open_pull_request` is a custom tool that the host answers with its own GitHub token. The repository, the base branch and the `Fixes` line come from the server's config and the webhook.

The host also checks the agent's text the way Sentry's and GitHub's own parsers read it. A title or body that would close another issue is defused, whether it says `Closes #12` or says `Fix the crash` with `BILLING-7` a few words later. Commit messages are treated more strictly: a branch whose commit messages would close another issue is refused.